Jury duty will keep the only developer of a newsletter-digest service away from her keyboard, and the Claude API step that condenses articles is dragging. She can hand off the investigation:

```
/claude-api latency-optimize find what you can, I'm out for two hours, keep it under fifty dollars
```

The command asks no questions, since nobody is there to answer. The fifty dollars is consent to spend up to that amount, and the two hours is a limit too. It says briefly what it will do, which credential variable and base URL the runs use, and what she will find. Its assumptions go in the report.

Her application's files stay as they were: changes are made and timed in a temporary copy and come back as patch files. The budget pays for measuring only, so unless she named one, the per-task limit is no extra cost.